An administrator who sees approval requests in Claude Desktop Code sessions after the shell command sandbox is working has not necessarily misconfigured anything. With default settings, a session in Manual or Accept edits mode asks the user about many commands whether or not the sandbox's network and filesystem limits contain them. Automatic approval for sandboxed commands is a separate Claude Code option that starts out turned off, and its name is `sandbox.autoAllowBashIfSandboxed`.